**We're moving several projects to the new projects experience. Does anything change in our monthly chargeback report?**

Expect some of them to take up two rows. In Usage and Cost Analytics API reports grouped by project, a claude.ai project that was upgraded to the new projects experience can be listed under two IDs, and so it can have two rows.

If your chargeback script assumes one ID per project, adjust it so that an upgraded project's rows are counted together. For names, the Claude Enterprise Analytics API offers Get Chat Project Usage for IDs starting with `claude_proj_` and Get Project Usage for IDs starting with `chan_`. Reports by project are in beta and available only to Claude Enterprise organizations with access to project tags.